A new hire at an HVAC contractor inherits the agent that writes installation quotes. She wants to know whether the model's answers reach the server bit by bit or all at once, and she is about to capture network traffic to find out.

The configuration already answers this. A self-hosted Claude Managed Agents server streams its replies in every case but one: the provider is `gateway` and that provider's `streaming` setting is off. Her server uses a different provider, so its replies stream.

On `gateway`, she would need to check `inference.gateway.streaming` and the format, because streaming is off by default for `bedrock-invoke` and `vertex-raw-predict`.

The answer decides how to fix failing long replies. Streamed replies call for turning off buffering in the model gateway. Non-streamed ones call for read timeouts that match `limits.model_call_timeout` (20 minutes by default).